**Cleaning up config: if I remove `agent_identity.wag.authorization_servers`, the `wag` credentials already in our vault keep working, don't they?**

They don't. On a self-hosted Claude Managed Agents server, that setting lists the OAuth authorization servers that the server asks for an agent's access token. Vault credentials of type `wag`, which stands for workload authorization grants, rely on it. With the list gone, calls under a stored `wag` credential fail, and the server accepts no new credential of that type. The setting is file only, so no environment variable can replace it. While you clean up, also keep the agent identity settings and the entries in `mcp.allowed_hostnames`, because grants need both.